**The `[journal] cache hit` log line**

`[journal] cache hit for ...` is printed to stderr by Anthropic's Python orchestration mode example for the Claude API whenever a subtask's result comes from the journal, a local JSON file of saved subagent results. After an interrupted fan-out is rerun, completed subtasks produce this line and only the unfinished ones are recomputed. Two limits apply. Deduplication works across runs and not within a single fan-out wave, and saved results continue to be served until the journal file is deleted.

```python
if cached is not None:
    print(f"[journal] cache hit for {key[:12]}", file=sys.stderr)
    return cached
```